An installed app stores its own kind of records inside a university department's Confluence site, and the department's developer needs to list them, see which belong to one page, and edit a single entry. They are neither pages nor blog posts. Confluence Cloud calls them custom content: content types defined by an app. The endpoint reference in the confluence plugin of Anthropic's claude-tag-plugins repository gives the v2 routes.

`GET /api/v2/custom-content` lists items and `POST /api/v2/custom-content` creates one. The `type` parameter is required, so she must know the app's type before she calls it. She can also pass `space-id`.

For items tied to one page, she uses the per-page route:

```
GET /api/v2/pages/{id}/custom-content
```

Once she has an item's ID, `GET`, `PUT` and `DELETE` on `/api/v2/custom-content/{id}` read, update or remove that one item.